Rafael has signed out and back in twice, and he has asked his organization's Owner to flip a switch off and on, yet he still can't reach his workstation session from his phone. He is trying Claude Code's Remote Control, which connects the Claude app to a session on his machine, and it keeps saying "Remote Control is disabled by your organization's policy". The error text also mentions `disableRemoteControl`.

That key is the first cause to check for this message. When the error mentions `disableRemoteControl`, the block comes from a settings file, so changing the sign-in or the organization's Remote Control toggle won't help. Rafael should look through his Claude Code settings files and remove the key. If the key turns out to be in managed settings, he needs to ask his administrator.